**Code Review: Request Builder for a Claude Fable 5.2 Agent**

*Context: Claude Fable 5.2 has preserved thinking, so the Claude API checks each replayed `thinking` block against the system prompt, tool set and messages that preceded it. This review covers a Python request builder whose behavior is described in each comment.*

**1. Today's date is interpolated into the system prompt on every request.** Please remove it. A system prompt re-rendered with per-request content such as a date, counter or live state is an accidental (tier 1) break, and no product feature depends on that edit. The conversion of history into our domain objects and back deserves the same treatment if it causes drift.

**2. A reminder is injected each turn and stripped on the next.** This is a fixable (tier 2) break, as is the status block that we re-render at the tail. Both need an append-only form. For the status block, add the new state as a fresh turn and leave the old one alone.

**3. Disconnecting a plugin deletes its tool from `tools`.** Changing the tool set mid-conversation is also tier 2. Keep the entry in `tools` and withdraw it with `tool_removal`; `tool_addition` is the counterpart for adding one.

**4. The `cache_control` markers move, and `tools` is sorted differently between requests.** No change requested. Neither alters the compared prefix, so both are tier 0. The retry path, the regenerate button, checkpoint restore, rewind, branching and resubmitting an edited latest turn are equally safe, along with server-side threshold compaction and context editing.

To confirm items 1 to 3, run `prefix_diff.py` from the migration workflow on captured bodies. It compares consecutive requests in the parts the check covers and describes differences in the API's terms, and `--scan` will grep the repository for similar code.